**Q: HR wants a few Claude items for our new-hire Day-1 checklist. What goes on it, and is the desktop app mandatory?**

Anthropic suggests four items:

1. Install the Claude desktop app. This one is conditional: it applies if the person's work needs files and applications on their computer, or if your organization requires the app.
2. Authenticate 3 connectors, the links that let Claude reach tools such as Google Drive, Slack or Salesforce.
3. Install the department plugin, the package of skills and connectors for their team.
4. Run that plugin's flagship skill.

The desktop app is therefore not needed for everyone unless your organization makes it a requirement. "Installing Claude Desktop" has the setup steps.